# Troubleshooting: the MCP Registry cannot find `mcp-name:` for a Cargo crate

**Applies to:** Rust servers for the Model Context Protocol (MCP) published on crates.io and listed in the MCP Registry (currently in preview) with `"registryType": "cargo"`.

**Symptom.** Ownership verification does not find your token, although the README contains a line copied from a PyPI or NuGet project:

```markdown
<!-- mcp-name: io.github.username/widget-mcp -->
```

**Cause.** To confirm that you own a crate, the registry looks for the string `mcp-name: $SERVER_NAME` in the package README. What it inspects is the README after it has been rendered to HTML and served from the static CDN of crates.io. During that markdown-to-HTML conversion, crates.io removes HTML comments. PyPI and NuGet preserve comments when they render a README, so the hidden form succeeds there, but for Cargo the token never reaches the HTML that the validator reads.

**Fix.** Write the token as visible markdown text. The recommended pattern is a simple bullet in the Links section of the README:

```markdown
- MCP Registry name: `mcp-name: io.github.username/widget-mcp`
```

**If the token is already visible.** Compare the part after `mcp-name:` with the `name` field in `server.json`, the file that describes your server to the registry. The two must match. For the bullet above, `server.json` needs this line:

```json
"name": "io.github.username/widget-mcp"
```

The crate identifier, `widget-mcp` in this case, is not the value to put in the token. The `$SERVER_NAME` portion is the full server name.